**Python, Compliance API, local session transcript: `block["input"]["file_path"]` throws a TypeError. Why?**

You are indexing a string. In transcripts from the local session messages endpoint (Claude Enterprise), a `tool_use` block records a tool call with the fields `id`, `name`, `input` and `truncated`, and `input` is JSON-encoded text, for example `"{\"file_path\":\"tests/auth_test.py\"}"`. Decode it first, and only when the block is complete:

```python
import json

if block["type"] == "tool_use" and not block["truncated"]:
    args = json.loads(block["input"])
    print(args.get("file_path"))
```

The `truncated` check matters. When the `tool_use_input_max_bytes` cap (10,000 bytes by default) cuts an input short, the remaining string is no longer valid JSON. For those blocks, refetch with a higher cap, or pass `-1` for the server maximum of about 1 MiB.